**Is Claude Tag read-only mode a total freeze?**

*If I enable it, can I treat every part of our Claude Tag configuration as untouchable by humans?*

No. Claude Tag read-only mode blocks most manual changes in claude.ai and Slack, but some remain allowed. One example involves Claude Tag Bundles, which give Claude access to things such as repositories. The mode refuses attaching or detaching a Bundle by hand, yet people can still edit a Bundle's contents. Anthropic's "Claude Tag read-only mode rules" page lists the exceptions, so consult it before deciding what your automation needs to watch. That automation runs on the Claude Tag API, which is in beta for Claude Enterprise organizations only.